`"sandbox_network"` and `"sandbox_other"` are categories of `claude_code.safety_event`, an OpenTelemetry event sent only by Claude Code v2.1.307 through v2.1.311. `"sandbox_network"` means that the tool call ran and the sandbox's network proxy refused a connection or request. `"sandbox_other"` is the same outcome, except that no refused target reads as a host name or IP address. Both give detail in `sandbox_violation_count`. Proxy refusals can be found under any `category` by filtering for that attribute being present and not `"0"`. Claude Code v2.1.312 and later don't send the event.